**One codebase, three client setups**

*We're writing shared Sign in with Claude code for several apps. Is `client_secret` always how they identify themselves to `auth.claude.com`?*

Only for apps that have a client secret. The fields follow each app's setup:

- **Client assertion** (a short-lived JWT from your identity provider): send `client_assertion` with the JWT, and `client_assertion_type` set to `urn:ietf:params:oauth:client-assertion-type:jwt-bearer`.
- **Client secret:** send `client_secret` in place of both assertion fields.
- **Public client:** it has no client assertion, so omit `client_assertion_type` and `client_assertion`. The function that reads the JWT from a file isn't needed either.

Your shared code should therefore branch on the app's client setup. Sign in with Claude is a Beta Service, and these parameters can change during the beta.